Managing the versions of a skill in the Claude API comes down to four operations on two paths. Adding a version (POST) and listing versions (GET) need only the skill's identifier, `skill_id`:

```
/v1/skills/{skill_id}/versions
```

Retrieving (GET) or deleting (DELETE) a single version also needs the `version` parameter:

```
/v1/skills/{skill_id}/versions/{version}
```

In that order, the endpoints are named Create Skill Version, List Skill Versions, Get Skill Version and Delete Skill Version.